The `fraud-detection` skill in anthropics/healthcare stores everything it fetches or generates at `~/.claude/data/healthcare/fraud-detection/`, with `data-cache/` and `out/` as subdirectories. That location sits outside the plugin install path, which is wiped on upgrade. The parent directory can be changed with `$CLAUDE_HEALTHCARE_DATA`, and each skill appends its own name to it. The skill resolves the variable once at the start of a run:

```bash
export CLAUDE_HEALTHCARE_DATA="${CLAUDE_HEALTHCARE_DATA:-$HOME/.claude/data/healthcare}"
```